Message Batches items on Claude Opus 5.6 handle prefix check failures differently from ordinary Messages API requests. The prefix check tests that the `system` prompt, `tools`, and messages before a returned thinking block are unchanged. A regular request that fails gets a 400 error by default. A batch item that fails gets no error by default, and the API can drop the failing thinking blocks instead.